The Claude Fable models (Claude Fable 5.2, Claude Fable 5.1 and Claude Fable 5) appear by name on four platforms that support Enterprise Frontier Safeguards (EFS) for customer traffic, meaning EFS that a company offers to its own customers. Those four are the Claude API, Amazon Bedrock (bedrock-runtime), Claude Models on Google Cloud (Anthropic managed) and Claude Models on Google Cloud (Google managed). Each provides beta support on the Messages API. The fifth platform, Claude Platform on AWS, does not name individual models and gives its beta support as "All models".